Lena, a data scientist, wants to turn on a Claude Code plugin named `report-builder` that relies on two helper plugins. Her plan is to track down each helper and switch it on by hand first.

That step is built in. When a plugin declares dependencies, meaning other plugins it needs, the shell command `claude plugin enable` enables them along with it:

```bash
claude plugin enable report-builder
```

The command can still fail because of a dependency. If one isn't installed, enable fails and prints the `claude plugin install` command for each missing dependency, so Lena can run those lines and try again. If one is blocked by her organization's plugin policy, enable fails and names the blocked dependency. Enable also fails when a dependency is set to `false` at a scope with higher precedence than the one being written. A failure exits with code `1`.